A self-signed SSL certificate will fail for a Zoom App, so a valid certificate is needed; developers working locally can rely on ngrok, which supplies HTTPS automatically. Every endpoint must be served over HTTPS, with TLS 1.2 as the lowest acceptable version, and plain HTTP has to redirect to HTTPS. The partner-built Zoom plugin's Zoom Apps security guide groups these rules under the heading TLS Requirements.